**I assumed "Building with the Claude API" was purely about code and endpoints. Do I need a separate resource for writing good prompts?**

Prompt writing is part of that course. "Building with the Claude API" on Claude Academy has a module called "Prompt engineering techniques", which comes third, right after the module on prompt evaluation. It begins with a general lesson on prompt engineering and then gives one lesson to each of four techniques: being clear and direct, being specific, giving a prompt structure with XML tags, and providing examples. You finish the module with a quiz on prompt engineering techniques, and the course then moves on to tool use with Claude.